`SDKHookResponseMessage` is the message type that the TypeScript Agent SDK (`@anthropic-ai/claude-agent-sdk`) emits when a hook finishes executing. It is a system message with `subtype: "hook_response"`. The fields `hook_id`, `hook_name` and `hook_event` identify the hook, and `output`, `stdout` and `stderr` hold what it produced. `exit_code` is optional, while `outcome` is always present and takes one of three values.

```typescript
type SDKHookResponseMessage = {
  type: "system";
  subtype: "hook_response";
  hook_id: string;
  hook_name: string;
  hook_event: string;
  output: string;
  stdout: string;
  stderr: string;
  exit_code?: number;
  outcome: "success" | "error" | "cancelled";
  uuid: UUID;
  session_id: string;
};
```